Logs can't connect a message to a person for requests sent before the logging began, so it often makes sense to set this up well before it's needed. For Safety Cases in the Enterprise Frontier Safeguards beta, which list the ID of each message they cover, Anthropic's recommended practice is to record your own user ID beside the `id` of every Messages API response, a value of the form `msg_...`. You can also have an identifier returned in the Transcript itself by putting an opaque ID in `metadata.user_id`.